**Q: My plan is to search, then download every result page and pass them all to Claude. Is there a less wasteful pattern?**

Yes, Claude Platform calls it cite-then-fetch, and it pairs the web search tool with the web fetch tool. Search surfaces candidate URLs, and fetch retrieves full page content only for the relevant ones. In this pattern the agent runs a search, inspects the snippets, picks the two or three results that actually look relevant, and fetches just those, which avoids fetching everything upfront. Declare both tools in the request's `tools` array:

```json
{
  "tools": [
    { "type": "web_search_20260209", "name": "web_search" },
    { "type": "web_fetch_20260209", "name": "web_fetch" }
  ]
}
```